An operator sees a staged change as a `change_preview` card in the commerce-agents merchant agent (anthropics/commerce-agents), and seeing the card approves nothing. By default the staging tools emit the card themselves. The MCP server is the exception: events from its executor never reach the operator, so there the hosted agent shows the card by calling `present_change_preview`, the same tool used to bring an earlier change back up. The switch that the MCP server turns off is `stage_shows_preview`, in `merchant_agent/config.py`.